Enterprise Managed Users (EMU) on GitHub Enterprise Cloud affects how members should set up Claude's GitHub integration, the feature that connects repositories to Claude chats and projects. A user in such an organization should connect GitHub while two conditions hold: the user is signed in with the managed account, and the user has an active single sign-on (SSO) session.